**Is there a way to see exactly which tools an MCP server gave Claude, schemas included?**

Yes, under the `mcp-client-2026-09-15` or `mcp-client-2026-11-21` beta header of the MCP connector. When the Claude Messages API asks a server for its tools while producing a response, that response begins with an `mcp_tool_listing` block. You get one block per server that was asked. `mcp_server_name` identifies the server, and each item in `tools` has a `name`, `description` and `input_schema`.

```json
{
  "type": "mcp_tool_listing",
  "mcp_server_name": "example-mcp",
  "tools": [
    {
      "name": "echo",
      "description": "Returns the text it receives.",
      "input_schema": {
        "type": "object",
        "properties": { "text": { "type": "string" } },
        "required": ["text"]
      }
    }
  ]
}
```

A server whose toolset is pinned isn't asked, so it produces no such block.